**Keeping MCP tool results small**

Whatever an MCP tool sends back lands in Claude's context, so passing along a full API response spends room on fields that do nothing for the task. A tool should return the useful fields and omit the rest. In a fictional meeting room API, room records include a floor and a cost center, which Claude does not need for finding a room. The trimmed result keeps the id, name and seat count:

```json
{"available_rooms": [{"id": 3, "name": "Room 215", "seats": 12}]}
```

That response comes from the example tool `find_available_rooms`.